**Q: Some of our users' browsers never load the Zoom video script. I was going to just host a copy ourselves and forget about it. Is that fine?**

Not as a set-and-forget move. The Zoom plugin's Video SDK for Web reference (in anthropics/knowledge-work-plugins) notes that some networks and ad blockers can block the CDN domain `source.zoom.us`, and its preferred remedy in managed environments is allowlisting that domain. Mirroring or self-hosting is a fallback, to be used only if it is permitted and you can keep versions in sync.

```bash
curl "https://source.zoom.us/videosdk/zoom-video-1.12.0.min.js" -o public/js/zoom-video-sdk.min.js
```

```html
<script src="js/zoom-video-sdk.min.js"></script>
```

If you go this way, update the local copy whenever Zoom releases a new SDK version.